Michele Catasta, President and Head of AI at Replit, described the people the platform reaches in Anthropic's Replit case study: "I'm approached by people who didn't even feel the permission to create software in their life." He added that they "always had an amazing business idea" and are now going from 0 to 1 completely in Replit, the agentic software creation platform that runs on Claude. In his words, "This is changing people's lives."